Analyzing experimental data inside the agentic loop as it is produced, with automated code generation, data visualization and hypothesis refinement, calls for advanced multimodal capabilities that can interpret scientific graphs and process experimental data. Skarlinski named this as the next frontier for FutureHouse in Anthropic's case study. Public access to the platform, subject to usage limits for individual researchers, was another plan that FutureHouse had when the case study was written.